Some teachers want to preview the tier changes in chat before documents are built, so Claude asks them to pick "Quick draft first" or "Go ahead and build it". The second option yields the teacher plan and three editable, printable tier documents, and it is what happens unless the teacher actually requests the draft; every other answer leads through Steps 2–3 directly to output in Step 5. The question stays separate even when it travels with early questions about state, the lesson or learner needs, and it stands by itself if there are none. Anthropic's k12-lesson-differentiation skill calls this Step 4, the draft offer.